**An error replaces the tool's result**

An error in place of your MCP tool's result, during one of Claude's experimental file transfers, has three causes to look for. The first is a copy of the download URL outside its target, the part of the result that tells Claude where to fetch the file. The second is a header name listed twice. The third is a response over its limit: a response that finishes an upload, asks Claude to send a file, or returns a file must stay under 1,000,000 bytes, with room to spare.